**Questions and answers on reading a RAG evaluation log**

These questions concern the end-to-end evaluation recorded in the Claude Cookbook guide to retrieval augmented generation (RAG), published July 2, 2024. In it, a judge model compared each generated answer with a reference answer.

*How long did the run take, and how was progress reported?* It worked through 100 questions at about 5 seconds apiece. A running accuracy was printed periodically, for example "Processed 70/100 questions. Current Accuracy: 0.6429". A full run can take a while and may hit rate limits depending on your usage tier.

*Should a new run reproduce 0.6429?* No. Claude 3 Haiku generated those answers and Claude 3.5 Sonnet judged them, so absolute values differ on current models.

*Why did a mostly accurate answer about streaming fail?* Claude 3.5 Sonnet marked answers incorrect when they dropped a critical piece of the reference answer, however accurate the remainder was. The question concerned deltas, the incremental updates in a Claude API stream. The generated answer rightly said that `tool_use` deltas hold partial JSON strings for the `input` field and that text deltas are simple text updates. It omitted the timing.

*What was the missing timing detail?* Streaming events for `tool_use` may arrive with delays between them, since the model emits one complete key-value pair at a time. The judge treated this as a key technical detail about how the streaming works and scored the answer as incorrect.